**App tool limits that affect a whole view**

Three limits on app tools apply to an MCP App's view (one rendered instance of its UI in Claude) with the same consequence. A view can have at most 64 tools. All of its tool definitions together can take at most 1 MiB as JSON. Every tool needs `type: "object"` at the root of its `inputSchema`. If any one of these is broken, Claude can't use any of the view's tools. A valid root looks like this:

```ts
inputSchema: {
  type: "object",
  properties: { name: { type: "string" } },
  required: ["name"]
}
```